While simplifying a poetry-workshop app, a developer replaces several hand-placed reuse markers with one setting for the whole request. Out of curiosity, he asks whether the switch changes what Anthropic keeps of the poems and the feedback.

Both styles of prompt caching on the Claude Messages API are treated alike. Automatic caching (a top-level `"cache_control": {"type": "ephemeral"}` field) and explicit caching (`cache_control` on individual content blocks) are each eligible for zero data retention (ZDR), with restrictions applying to Covered Models.

Anthropic does not store the raw text of prompts or of Claude's responses, with two exceptions. The first is when a model's own data retention requirements apply. The second is where storage is needed to comply with law or combat misuse. He can pick automatic or explicit caching on technical merit, and check the retention requirements of the model the app calls.